**A query in my TypeScript MCP chat client blew up with an error. How do I keep the next question from resending it?**

Roll the history back. The chat loop of the TypeScript client in the "Build an MCP client" tutorial saves the length of `this.messages`, the stored conversation, before each query. If `processQuery` (the method that talks to Claude and runs tools) throws, the loop restores that length:

```typescript
const historyLength = this.messages.length;
try {
  const response = await this.processQuery(message);
  console.log("\n" + response);
} catch (e) {
  this.messages.length = historyLength;
  console.log(`\nError: ${e instanceof Error ? e.message : String(e)}`);
}
```

Truncating the array removes the failed query and any messages added after it, so a follow-up doesn't send it again. Earlier turns remain in place, and the user sees the error.